Some Enterprise Admin Console settings, a gateway address or a provider base URL among them, need the developer's consent before Claude Code uses them, but only in an interactive terminal session. The VS Code extension and `claude -p` skip the question and apply the settings right away. A developer who refuses in the terminal sees Claude Code exit and gets the same question on the next start. The prompt is titled **Managed settings require approval**, and the choice that accepts it is **Yes, I trust these settings**.